**Q: I remember thinking being on or off. Are `enabled` and `disabled` still the only options in the Messages API?**

No, the `thinking` parameter of the Claude Messages API has four types. `"adaptive"` lets Claude decide when to think and how much. `"enabled"` is manual extended thinking, where you supply a `budget_tokens` value yourself. The remaining two are `"disabled"` and `"between_tools"`.

```json
{"thinking": {"type": "adaptive"}}
```

Don't assume every model takes all four. The accepted `type` values vary from model to model, and so does the behavior when you leave `thinking` out of the request entirely. Look up your specific model in Anthropic's thinking documentation before picking a type.